**How to start, join and shut down with the Zoom Video SDK for Linux**

These steps follow the example in the video-sdk skill of the Zoom plugin, found in the partner-built folder of Anthropic's knowledge-work-plugins repository.

**Step 1. Create the SDK object.** `CreateZoomVideoSDKObj()` is the entry point and returns a pointer to the `IZoomVideoSDK` singleton, the root object of the SDK.

**Step 2. Initialize it.** Fill a `ZoomVideoSDKInitParams` structure and pass it to `initialize()`. This call has to precede every other SDK operation. The example points `domain` at `https://zoom.us`, turns logging on, names a log file prefix, and chooses heap mode for video, share and audio raw data alike.

```cpp
IZoomVideoSDK* video_sdk_obj = CreateZoomVideoSDKObj();

ZoomVideoSDKInitParams init_params;
init_params.domain = "https://zoom.us";
init_params.enableLog = true;
init_params.logFilePrefix = "bot";
init_params.videoRawDataMemoryMode = ZoomVideoSDKRawDataMemoryModeHeap;
init_params.shareRawDataMemoryMode = ZoomVideoSDKRawDataMemoryModeHeap;
init_params.audioRawDataMemoryMode = ZoomVideoSDKRawDataMemoryModeHeap;

video_sdk_obj->initialize(init_params);
```

**Step 3. Join a session.** Put a session name, a user name and a JWT token into a `ZoomVideoSDKSessionContext`. The `joinSession` method either joins or creates the session and hands back an `IZoomVideoSDKSession*`.

```cpp
ZoomVideoSDKSessionContext ctx;
ctx.sessionName = "my-session";
ctx.userName = "Bot";
ctx.token = "jwt-token";

IZoomVideoSDKSession* session = video_sdk_obj->joinSession(ctx);
```

**Step 4. Tear down.** The example leaves the session first, releases SDK resources with `cleanup()` second, and destroys the SDK object last. The argument to `leaveSession` is `bool endSession`. The example passes `false`, and a host can use the method to end the session for all.

```cpp
video_sdk_obj->leaveSession(false);
video_sdk_obj->cleanup();
DestroyZoomVideoSDKObj();
```